The Salesflare connector for Claude supports analysis and preparation as well as record lookup. A user can have Claude summarize the history of a relationship, identify which deals need follow-up, and prepare better outreach that draws on real context from the CRM (customer relationship management system). According to its Claude marketplace listing, the connector brings that context into Claude "so sales teams can work faster while staying grounded in their actual Salesflare data."